In `--add` mode, the `/client-comms-log` skill of Anthropic's legal-clinic plugin (anthropics/claude-for-legal) collects the case ID, which is required, and the date and time, which default to now. Direction is `in` for client to clinic or `out` for clinic to client. Medium takes one of these values:

```
call | email | text | letter | in-person | video | voicemail-left | voicemail-received
```

The skill also records the student's name, the duration or length, and the client-side party: the client's name, or "third-party: [description]" for opposing counsel, a family member and the like.